**To cut one click from our funnel, could the connector auto-approve access for people who came in through Continue with Claude?**

Don't. Your permission screen, where a person lets an OAuth client access their account with you, has to appear every time. The `idp_hint=claude` parameter can be added to a URL by anyone, so it tells you nothing about the person or about which client sent the request. That client might not be Claude, and the screen is where the person can notice. Display three details: the client's name, the host of the client's `redirect_uri`, and the email address of the person's account with your product. Signing in with Claude is a Beta Service, and its behavior can change.